HTTP 400 and HTTP 529 have separate roles in fallback credit recovery (Claude Platform beta, `fallback-credit-2026-07-01`), where a refused request is retried on another model with the refusal's token. A 400 is a rejection of that retry, and the code steps down to the next, simpler one. A 529 that reports redemption as temporarily unavailable keeps the token, and the SDK retries it. Python code therefore handles the 400 alone (`send` is the application's request helper):

```python
try:
    response = send("claude-opus-4-8", retry_messages, retry_token)
    break
except anthropic.BadRequestError:
    if index == len(attempts):
        raise
```